Take a research session whose earlier turns came from Claude Mythos 5.2 or Claude Fable 5.2 and that must continue on a 5.6 model through the Claude API. Claude Sonnet 5.6 would not read those `thinking` blocks. It handles reasoning from Claude Haiku 5.5, Claude Sonnet 5.5, Claude Opus 5.5, Claude Opus 5 and earlier Opus, Sonnet and Haiku models. The model that reads all of those, plus the 5.2 blocks and Claude Sonnet 5.6's, is Claude Opus 5.6.